**If I add our SSO host as an MCP tunnel route in Claude Enterprise, only the OAuth token path gets exposed, correct?**

That's a mistaken assumption. A route exposes each path on its internal host and port. Claude can reach those paths, and so can any process that can reach the tunnel's proxy. Take this route:

```yaml
routes:
  auth: https://sso.example.corp:8443
```

Everything served on `sso.example.corp` at port 8443 becomes available through it, whether or not it relates to OAuth. For that reason, point the authorization server route at an address that serves only the OAuth endpoints if you have one available.